Reading, changing and removing a single Managed Agents session resource produce three different types in the Anthropic Rust SDK, even though the requests share the path `/v1/sessions/{session_id}/resources/{resource_id}`. A GET from `retrieve(ResourceRetrieveParams)` yields `BetaManagedAgentsGetSessionResource`. A POST from `update(ResourceUpdateParams)` yields `BetaManagedAgentsUpdateSessionResource`. A DELETE from `delete(ResourceDeleteParams)` yields `BetaManagedAgentsDeleteSessionResource`. For a page of the session's resources, `list(ResourceListParams)` sends GET to `/v1/sessions/{session_id}/resources` and yields `Page<BetaManagedAgentsSessionResource>`. The beta accessor that holds these methods is `client.beta().sessions().resources()`.

```rust
// params: ResourceRetrieveParams
client.beta().sessions().resources().retrieve(params).await
// BetaManagedAgentsGetSessionResource
```